An engineering manager, Stefan, has under an hour free on Friday and wants his team to learn how to hand off side tasks in Claude Code without flooding the main conversation. He needs something short, and he also has to tell people up front whether they will earn a credential for finishing.

The Claude Academy course "Introduction to subagents" fits the slot. It has 4 lessons and takes 45 minutes. Its subject is delegating tasks to Claude Code subagents, which are isolated assistants that work in their own context windows and return focused summaries. On the credential question, Stefan should be clear with his team: this course has no completion badge, so anyone who is hoping to collect one will not get it here.